A developer at a wedding-planning app estimates spend per feature from token counts. Her report has a summary tab with three totals and a breakdown tab fed by the nested detail objects. During a trial of `claude-sonnet-4-6` through the OpenAI Python SDK, the summary fills in and the breakdown stays blank.

Nothing is misconfigured. Anthropic's OpenAI SDK compatibility layer, which lets OpenAI client code call the Claude API, fully supports `usage.prompt_tokens`, `usage.completion_tokens` and `usage.total_tokens`. The two nested fields, `usage.prompt_tokens_details` and `usage.completion_tokens_details`, are always empty. For Claude rows, the report should rely on the three counts only:

```python
import os
from openai import OpenAI

client = OpenAI(
    api_key=os.environ.get("ANTHROPIC_API_KEY"),
    base_url="https://api.anthropic.com/v1/",
)
response = client.chat.completions.create(
    model="claude-sonnet-4-6",
    messages=[{"role": "user", "content": "Suggest a seating plan for 40 guests."}],
)
usage = response.usage
print(usage.prompt_tokens, usage.completion_tokens, usage.total_tokens)
```